Reaching Wiley's journal articles from Claude Code depends on the account: Claude Code has to be signed in with the same Claude account in which the connector was set up. If a different account is active, this command switches it:

```
/login
```

A restart of Claude Code follows the sign-in. The connector in question is Scholar Gateway (Beta), and connecting it in Claude must come before any of the Claude Code steps.